**Questions and Answers: The Canopy Issue Detail Panel**

These answers describe what the Canopy build plan specifies for its JIRA-like project management app. The plan is `prompts/canopy/BUILD_PLAN.md` in Anthropic's archived repository anthropics/riv2025-long-horizon-coding-agent-demo, built for the AWS re:Invent 2025 demo.

**How does an issue open?**
It slides in from the right as a 680px panel, or appears as a modal overlay on smaller screens.

**What is in the main area?**
The plan lists an editable summary, a status dropdown and a markdown description editor that has a preview toggle and saves automatically on blur, when the field loses focus. An Activity section has three tabs (All, Comments and History) and supports @ mentions with user autocomplete.

**Does the content depend on the issue type?**
Yes. An Epic, the parent type for Stories, Tasks and Bugs, gets a child issues section with its linked stories, tasks and bugs, a progress bar and a "Link issue" button. Stories, Tasks and Bugs get an inline sub-task list with completion checkboxes and an "Add sub-task" input.

**Where are the issue's other fields?**
A 200px sidebar on the right of the panel holds Assignee, Reporter (usually read-only), Priority, Labels, Sprint, Epic, Story Points, Due Date, Components and Time Tracking. Time Tracking covers an estimate, time spent and a log work button. Custom fields follow if any are defined, and the created and updated timestamps come at the bottom.

**Which keys work in the panel?**
Escape closes it. E edits the summary and C focuses the comment input. M assigns the issue to the current user, whereas A opens the assignee dropdown. L opens the labels dropdown and P opens the priority dropdown.